**Q: I heard MCP deprecated Sampling. My server calls `sampling/createMessage` all over the place. Could the very next spec revision after the deprecation just drop it on me?**

Not if that revision ships within a year. SEP-2577 (created 2026-04-14), the Model Context Protocol proposal that deprecates Roots, Sampling and Logging, says that all specification versions released within one year of the deprecating version's release MUST continue to include the three features, marked as deprecated. The clock starts at the release of the version that first carries the deprecation, which the proposal planned for June 2026. Your `sampling/createMessage` requests therefore stay part of every MCP version published in that one-year window. SEP-2577 is a historical record, so confirm details against the current specification.